**Watching handoffs while they happen**

Yuki teaches a course on research automation. In her demo, a planning agent hands questions to several search helpers, and the class stares at an empty screen until the final answer arrives. She wants students to see the handoffs.

In a Claude Managed Agents multiagent session (beta `managed-agents-2026-04-01`), a delegation can be followed live through the session event stream. The orchestrator plans and delegates, and each worker instance runs in its own session thread. Three events trace that activity: `thread_created`, `thread_message_sent` and `thread_message_received`.

Yuki has her script read the session's event stream and print those three events as they come in. The class can then watch threads being created and messages passing while the workers research in parallel. The Claude Cookbook orchestrator-pattern notebook (July 2, 2026) covers following a delegation this way.